# Decision guide: tools for a long Claude Code session

Long sessions raise four separate needs, and the Claude Code releases of May 11 and May 13, 2026 added a tool for each.

| Need | Tool | Added in |
|---|---|---|
| Keep Claude working until something is true | `/goal` | 2.1.139 |
| Shrink old context and keep recent turns | "Summarize up to here" | 2.1.141 |
| Find an earlier prompt | `{` and `}` in transcript view | 2.1.139 |
| Report a problem that spans sessions | `/feedback` with recent sessions | 2.1.141 |

Choose `/goal` when the task has a completion condition you can state. As released in 2.1.139 (May 11, 2026), it kept Claude working across turns until the condition was met. It worked in interactive mode, `-p`, and Remote Control, and an overlay panel showed live elapsed time, turns, and tokens.

When the early part of the conversation is the bulky part, open the Rewind menu. The "Summarize up to here" option from 2.1.141 (May 13, 2026) compressed earlier context while leaving recent turns intact.

Reading back calls for transcript view, where 2.1.139 added `{` and `}` to jump between user prompts, `?` for keyboard shortcuts, and `v` to toggle the shortcut panel. That release also added `/scroll-speed`, which tuned mouse wheel scroll speed with a live preview.

For an issue larger than the current session, 2.1.141 let `/feedback` include recent sessions from the last 24 hours or 7 days.